From an empty Python file to a script in which `claude-opus-5-6` can call a weather tool, the path is short. Import `Anthropic` and `beta_tool` from `anthropic`, create the client, decorate the tool function, and pass the model, token limit, tools, and messages to the SDK. Iterating over the returned object yields messages. The method that builds it is `client.beta.messages.tool_runner()`, the beta tool runner.

```python
import json
from anthropic import Anthropic, beta_tool

client = Anthropic()


@beta_tool
def get_weather(location: str, unit: str = "fahrenheit") -> str:
    """Get the current weather in a given location.

    Args:
        location: The city and state, e.g. San Francisco, CA
        unit: Temperature unit, either 'celsius' or 'fahrenheit'
    """
    return json.dumps({"temperature": "20°C", "condition": "Sunny"})


runner = client.beta.messages.tool_runner(
    model="claude-opus-5-6",
    max_tokens=1024,
    tools=[get_weather],
    messages=[{"role": "user", "content": "What's the weather like in Paris?"}],
)
for message in runner:
    print(message)
```